To find the cheapest setup for a meeting-notes tool on the Claude API, a developer starts with the smallest model at low effort. It misses the quality bar. Now she could try a bigger model or more effort, and nothing tells her which.

The staircase walk avoids this by entering elsewhere. Lay out model tiers as rows, most capable on top, and effort levels as columns from low to high. Enter at the top-left corner: the highest cost-plausible new-generation tier, meaning one not screened out as too expensive, at low effort. Only this corner is unambiguous. A pass drops the rest of that row and sends the walk down a tier, while a fail presumes lower tiers fail at that effort and sends it right. Her bottom-left start requires probing both uphill directions.